**Which admin setting decides how far back transcripts go**

A construction company's developer is sizing a date picker for a transcript viewer. An admin mentions limiting projects to one year, and the developer assumes desktop Claude conversations share that limit.

They do not. Content captured for local sessions, the Compliance API's term for conversations on users' machines in Claude Enterprise organizations, is stored for 6 years from capture by default. A finite custom conversation retention period replaces that default, whether shorter or longer, when the organization that ran the session has set one. The setting lives on the Data and privacy page under **Organization settings** in claude.ai. Only a period for chats or for all data counts; periods for projects or artifacts have no effect on local sessions.

One exception matters: the 6-year default does not apply in organizations with HIPAA readiness enabled.